Two situations call for the same fix when a Java class describes JSON for Claude structured outputs. In one, a field or getter is not `public`, so the Claude Java SDK excludes it from the derived schema by default. In the other, an accessor has an unusual name instead of a conventional one like `getMyValue()`. For either case, put Jackson's `@JsonProperty` annotation on the member: it brings the non-`public` field or getter into the schema, and it lets you use the non-conventional getter name.